Dana, a cloud engineer at an online school, works on Claude Platform on AWS. While creating a new area for the tutoring team, she identified the school's S3 bucket by its `estrg_` ID, and the request failed with HTTP 400.

The code was `invalid_storage_arn`. On Claude Platform on AWS, the beta Create Workspace endpoint (`POST /v1/organizations/workspaces`) returns it in two cases: the External Storage ID in the request is neither a bucket ARN nor an `estrg_` ID, or it is the `estrg_` ID of AWS storage. Dana hit the second case.

AWS storage must be named by its bucket ARN, in this form:

```
arn:<partition>:s3:::<bucket_name>
```

Responses return that ARN as the storage's `id`. Dana replaces the `estrg_` value with the bucket ARN. The storage settings belong to `inference_data_privacy`, which requires `efs-2026-10-01` in the `anthropic-beta` header.